# Worked example: triaging four failures from a nightly Compliance API job

A job that calls the Compliance API leaves four failed requests in its log.

**Failure 1: 404, `Role not found.`** The type is `not_found_error`, which the organization, role, and group endpoints return when `org_uuid`, `role_id`, or `group_id` is nonexistent or outside any tree the key can read. Roles and groups can be deleted, and organizations can be unlinked. The engineer checks the role list endpoint, finds the ID missing, and reconciles it against recent role activities in the Activity Feed.

**Failure 2: 404 on `GET /v1/compliance/organizations/{organization_id}/settings`.** The message ends "not found in this organization's hierarchy". By design it looks the same for an organization outside the key's coverage, an invalid UUID, and an endpoint not enabled for the parent organization, so it discloses nothing about existence. List organizations confirms the ID. The endpoint is therefore not enabled for the parent, and the engineer contacts the Anthropic representative.

**Failure 3: 409 on `DELETE /v1/compliance/apps/projects/{project_id}`.** The project is in the new projects experience, and the message says it "has sessions attached to it that this API cannot delete". Candidates are a session the endpoint cannot delete (a thread connected to the owner's computer, or a thread session another user owns or started), a chat connected to the owner's computer, or more than 5,000 sessions. Here it is a connected thread. The owner could resolve or delete it, but chooses to disconnect the computer in Claude, and the job resends the delete.

**Failure 4: the same 409 on another project.** The owner tries deleting the project in Claude, which is possible in most cases but can leave some sessions. With neither route working, the engineer sends the `request-id` header to the Anthropic representative.